To learn when a Claude session goes idle or terminates, the Linear × Claude Managed Agents bridge subscribes to two Anthropic events, `session.status_idled` and `session.status_terminated`. The subscription is made in Claude Console at Manage → Webhooks, using the bridge's public URL followed by `/managed-agents/webhook`. One condition applies: the workspace holding this endpoint has to be the one that the bridge's Anthropic credentials belong to. The Console provides a secret of the form `whsec_…`, which the developer stores as `ANTHROPIC_WEBHOOK_SIGNING_KEY`.